**Naming rule and return type for stream methods**

*I'm writing a wrapper around the Anthropic C# SDK and want to treat all streaming calls uniformly. Can I count on a convention, or do names and return types vary?*

There is a convention you can depend on. Each streaming method has a name ending in `Streaming`, as in `client.Messages.CreateStreaming`, and the suffix is present even on a method that has no non-streaming variant. Your wrapper therefore shouldn't assume that removing the suffix yields another method. The return type is `IAsyncEnumerable`, which you iterate with `await foreach` to process chunks as they arrive. On the wire, these methods generally correspond to SSE (server-sent events) or JSONL responses.